To restrict Claude Console sign-in in Claude Desktop on 3P to the organizations in the Required organization list, an administrator works in the MDM profile, because the local configuration file, a bootstrap server response and the Admin Console cannot carry this setting. The profile must set `forceLoginOrgUUID` and use Claude Console sign-in with the Anthropic (Claude API) provider. The boolean that enforces the restriction is `enforceConsoleSignInOrgList`, added in version 5.11492.0.